**What does `handle_item()` cover?**

*Terse version: Claude Managed Agents, self-hosted worker, webhook handler. After claiming a work item, do I still fetch skills and post results?*

No. One call to the SDK method takes care of a claimed work item from start to finish: it downloads the skills, executes the tool calls, posts their results back, and returns. The name follows each language's style: `handle_item()` in Python, `handleItem()` in TypeScript, `HandleItem()` in Go. In Python, with `work` being an item from the work poller:

```python
await client.beta.environments.work.worker(workdir="/workspace").handle_item(
    work_id=work.id,
    environment_id=environment_id,
    session_id=work.data.id,
    environment_key=environment_key,
    work_secret=work.secret,
)
```

Your handler's job is to claim items and make this call once per item. These prebuilt self-hosted workers are a beta feature.